An engineering manager at an online retailer ran a mixed codebase: a Ruby storefront, a Go inventory service and an older PHP admin panel, all of which called Claude. She wanted trace data from each of them and feared that only one or two languages would be covered.

All three are covered. As part of Anthropic's OpenTelemetry export, in beta since its announcement on October 14, 2026, the Claude SDK emits OpenTelemetry spans in seven languages: Python, TypeScript, C#, Go, Java, PHP, and Ruby. Each of her services can produce spans through the Claude SDK in its own language, and the traces can go to any platform that accepts OTLP. SDK spans are one of two sources in the beta; spans from the API itself require adding an OpenTelemetry destination in the Claude Console.